**Q: I figured any file stored in the Claude Files API could be pulled back down whenever I wanted, but my download came back with a 400. Was I wrong?**

That assumption is mistaken. Only files generated by a tool, such as the code execution tool, can be downloaded through the Claude Files API. When a file has `downloadable: false`, the API responds with HTTP status 400 and this code:

```
error_code: "file_not_downloadable"
```

If that is the code in your response, the file you requested from GET `/v1/files/{file_id}/content` is marked as not downloadable. The error's `details` field is a `FileNotDownloadableErrorDetails` object, which carries the same `error_code`.